**I assumed the spend-by-tag view in Claude Enterprise accounts for every bit of spend on tagged work and only shows up in the settings screens. Is that right?**

Both parts need correcting. Project tags, the feature that lets eligible Claude Enterprise organizations label projects, chats, and sessions with their own codes, such as a charge code, shows most of their spend by tag. Anthropic's changelog uses the word "most", so the breakdown shouldn't be read as a complete total. There are also two places to see the figures: in organization settings, or through the API.